**`web_fetch.url_sources` in `anthropic_beta_agents`**

`url_sources` is a read-only block in the Anthropic Terraform provider's `anthropic_beta_agents` data source. It describes which sources contribute URLs that an agent's `web_fetch` tool may fetch. The path is:

```
items.tools.agent_toolset_20260401.configs.web_fetch.url_sources
```

Inside are three read-only attributes: `client_tool_results`, `server_tool_results` and `user_input`. The block is always in the object form, and it is null when not set, which allows every source.